An IT administrator is replacing forty Windows laptops and hopes staff will find their Claude chats waiting on the new machines. His first idea is to point Claude's data at a synced folder or rely on roaming profiles.

Neither works with Claude Desktop on Claude for Government. The application data directory, which holds conversations and projects (`%LOCALAPPDATA%\Claude-3p` on Windows), cannot be moved. It is fixed for each user and sits outside the Windows roaming profile, and conversations and projects do not sync between devices.

To back up a user's data or move it to a new device, he copies the folders that hold it with his endpoint management tools. Timing deserves attention: on the new device, the copy replaces any Claude Desktop data already there, including chats a user started before the copy arrived.